`board-game-design` is the skill included in the Board Game Design plugin on the Claude marketplace. Its description says when it should be used, opening with the words "Use when someone wants to make, create or design a game to play together". The kinds of game it names are a board game, a card game and a party game, and these may be for family, friends, a couple, a club or a present. The description adds a second case, which is when someone asks for a game idea.